The Athena Intelligence platform changed in step with Claude's generations, according to Anthropic's case study on the startup. During the Claude 3 era it was primarily a copilot for individual tasks like querying data and drafting summaries, and multi-step workflows still broke down. Claude Sonnet 3.5 improved instruction-following enough for Athena to reliably execute multi-step workflows described in plain English, with no custom model training. With Sonnet 4.5 and Opus 4.5, the platform began planning, executing, adapting and delivering end-to-end professional workflows.